**`chat_metrics` in List User Activity**

`chat_metrics`, of type `AnalyticsChatMetrics`, is the part of a `GET /v1/organizations/analytics/users` row that describes one user's claude.ai activity on a given day. Four of its counters are:

- `message_count`: messages sent
- `thinking_message_count`: messages that used extended thinking
- `shared_conversations_viewed_count`: times the user opened a shared conversation in a project
- `connectors_used_count`: MCP connector invocations

The endpoint is available to Claude Enterprise organizations and requires an API key with the `read:analytics` scope.